Web fetch events in a streamed Claude Messages API response follow a set order. A `content_block_start` opens a `server_tool_use` block named `web_fetch`. A `content_block_delta` of type `input_json_delta` then carries the URL in `partial_json`. The stream pauses while the fetch runs, another `content_block_start` delivers the `web_fetch_tool_result` block, and Claude's response continues. The first two events look like this:

```sse
event: content_block_start
data: {"type": "content_block_start", "index": 1, "content_block": {"type": "server_tool_use", "id": "srvtoolu_xyz789", "name": "web_fetch"}}

event: content_block_delta
data: {"type": "content_block_delta", "index": 1, "delta": {"type": "input_json_delta", "partial_json": "{\"url\":\"https://example.com/article\"}"}}
```